Skimming on his phone, a high school history teacher tends to tap a button without reading the paragraph above it. He wants to be able to peek at a lesson idea before committing to a full set of documents.

Step 4 of Anthropic's `k12-lesson-plan-creation` skill, the draft offer, is written with that habit in mind. Claude asks: "Should I build a full classroom-ready packet (lesson plan + student materials, as editable, printable documents), or do you want to see a quick draft first?" The two options are "Go ahead and build it" and "Quick draft first", the second being the lesson at a glance, right in chat.

Claude poses this through a structured question tool when one is available and in chat otherwise. The full wording belongs inside the question itself, because the teacher may act on it without reading the surrounding chat text.